A coworking space's chat assistant looked fine in demos, then failed the first time a member moved from asking about opening hours to booking a meeting room. Its developer had treated "support" as one job and tested it that way.

Customer support chat is a collection of different tasks, from question answering to information retrieval to taking action on requests, wrapped in one interaction. Before building with Claude on Claude Platform, break the ideal interaction into every task Claude should perform. This makes it possible to prompt and evaluate Claude for each task, and it shows the range of interactions that test cases must cover.

The developer lists greeting, answering plan questions, finding policy details and submitting bookings. An interaction flowchart of inflection points, where the conversation can branch depending on user requests, can help too.